The plan brief of the math-proof plugin's siege skill fixes when the judge sub-agent records that the goal is settled: in the very round whose result files first contain the complete written proof. Verify queries, which ask workers to check that proof, are composed in the same step, so the line they certify already has its number by the time their answers return. Numbering of new lines continues from the last entry of `DIR/ledger.md`, where DIR is the run directory, and follows the order in which the lines appear in the file.